# Design note: adding server-side fallback to a tool-using agent

Our agent calls the Claude API with tools, prompt caching, compaction and message threads. We plan to send the `fallbacks` field (beta header `server-side-fallback-2026-07-01`) so that another model takes over when a safety classifier refuses a request. This note records what the second model receives.

**Tools.** Server tools, the MCP connector and the advisor tool remain available, and the fallback model may call them. Images returned by MCP tools are the exception: after the handover they are omitted and no error signals it. If we force tool use or adopt async tools, each model in our list must accept that feature. Under default routing, where the API selects the model, candidates without async tool support are skipped.

**Context.** A prompt cache is tied to a single model, so the fallback model gets no reads from the cache that the first model built. With preserved thinking, it responds without whichever thinking blocks it can't read. Compaction and context editing carry over. A declined summary, however, doesn't trigger a fallback.

**Service tier.** All attempts run under the `service_tier` on the request.

**Threads.** The field has to be on all of a thread's requests or on none of them, so the decision is made when a thread starts. A turn written by a fallback model isn't stored in the thread, and the API might skip a fallback model.

**Tool runner.** It works with `fallbacks` when not streaming, but a stream can fail after a fallback. We will run it without streaming on these requests.